An engineer at a freight-tracking company maintains a backend job that asks Claude to classify shipment exceptions. The job already has an identity provider available where it runs, but it calls the Claude API with an old secret pasted into its configuration. She wants to stop storing a long-lived secret at all.

The old secret is a legacy workspace key: a Developer API key that acts as no one and works in the workspace it was created in. On Claude Platform, the right replacement depends on where the code runs. For a workload with an identity provider, use Workload Identity Federation, which needs no long-lived key.

So she doesn't need to create a personal or service account key for this job. The "Migrate from API keys" part of the Workload Identity Federation page covers the move.